**How to rename an external key with the Claude API and curl**

An external key config is an organization's CMEK (customer-managed encryption key) configuration in the Claude API. These steps give one a new display name through the Update External Key endpoint.

1. Put the ID of the External Key in `EXTERNAL_KEY_ID`. It fills the `external_key_id` path parameter, a string with a maximum length of 2048. An ID looks like `ekey_01SDCCSbTxrXDpWc1phhtcfK`.

2. Choose the name. The `display_name` body parameter is an optional string or null that holds a human-friendly name, and a string must have between 1 and 255 characters. An empty string is too short.

3. Send the request with the field to change in the JSON body:

```bash
curl https://api.anthropic.com/v1/organizations/external_keys/$EXTERNAL_KEY_ID \
    -H 'Content-Type: application/json' \
    -H 'anthropic-version: 2026-10-21' \
    -H "Authorization: Bearer $ANTHROPIC_API_KEY" \
    -d '{"display_name": "prod-us-key"}'
```

The API key travels as a bearer token in the `Authorization` header. The `anthropic-version` header is optional for this endpoint, and the command sets it to `2026-10-21`.

4. Read the result. A successful call answers with status 200 and an `ExternalKey` object. A sample response has nine top-level fields: `id`, `attachment` (shown as `{"type": "attached"}`), `created_at`, `display_name`, `geo`, `provider_config`, `type` (shown as `"external_key"`), `updated_at` and `user_profile_id`. Check that `display_name` holds the name that you sent.